A developer building a nightly log-analysis bot has a worker process running on her own server and an agent defined in Claude Managed Agents (beta), but nothing has reached the server yet. Work arrives only through a session. With a self-hosted sandbox, Anthropic runs the agent while her worker executes its tool calls, so she creates a session that names both the agent and the self-hosted environment, then sends the task as a `user.message` event. In the Python SDK:

```python
client = anthropic.Anthropic()

session = client.beta.sessions.create(
    agent=agent_id,
    environment_id=environment_id,
)

client.beta.sessions.events.send(
    session.id,
    events=[
        {
            "type": "user.message",
            "content": [
                {"type": "text", "text": "Summarize the errors in app.log."},
            ],
        },
    ],
)
```

Here `agent_id` holds the agent's ID, and `environment_id` holds the ID of the `self_hosted` environment that her worker serves.